A Jest suite that exercises calls to the Claude API should run with the `"node"` environment on Jest 28 or a newer release. If the suite is set to `"jsdom"`, it is outside what the client library currently supports. A team building a React Native app meets a similar limit, because that runtime is not supported for now. Both restrictions belong to the Anthropic TypeScript SDK, the `@anthropic-ai/sdk` package.